**Where can a customer-managed key live?**

Three key services can hold a customer-managed encryption key (CMEK) for Claude Platform: AWS KMS, Google Cloud KMS, and Azure Key Vault. You create the key there first, keep the values that the setup steps tell you to copy, and afterward add it as an external key with the Admin API. The request says which service holds the key through the `type` field of `provider_config`. In the Python SDK, the value passed to `client.organization.external_keys.create()` is one of these:

```python
"type": "aws"    # AWS KMS
"type": "gcp"    # Google Cloud KMS
"type": "azure"  # Azure Key Vault
```